Dmitri's Zoom App works for an hour, renews its login once, and then fails on the second renewal. His code keeps sending the same saved value each time.

The Zoom Apps SDK OAuth reference in the Zoom plugin, from Anthropic's knowledge-work-plugins repository, explains both symptoms. Access tokens expire in 1 hour, and refresh tokens are single-use: each refresh returns a new `refresh_token`. Renewal is a POST with the Basic client-credentials header:

```javascript
async function refreshTokens(refreshToken) {
  const response = await axios.post('https://zoom.us/oauth/token', null, {
    params: {
      grant_type: 'refresh_token',
      refresh_token: refreshToken
    },
    headers: {
      'Authorization': 'Basic ' + Buffer.from(
        `${process.env.ZOOM_APP_CLIENT_ID}:${process.env.ZOOM_APP_CLIENT_SECRET}`
      ).toString('base64')
    }
  });

  return response.data; // { access_token, refresh_token, expires_in }
}
```

Since the old token is spent after one use, Dmitri has to save the `refresh_token` from each response and send that one on the next refresh.